Without opening Webex, a person working in Claude can send a Webex message, read one, or run a search over every space and message they have. They can also set up and manage spaces, for example by asking Claude to create a new space called 'FY27 Planning', and they can share or download files. These messaging features belong to the Webex Suite MCP, listed in the Claude marketplace as Webex for Claude.